**Where checklist answers are saved in Clinical Trial Forecast**

The Clinical Trial Forecast skill (anthropics/life-sciences repository) builds a fact card for each key trial from a 24-item checklist, and groups of checklist workers produce the answers. The files `analyses/<NCT>/items/*.json` and `groups/*.md`, with `<NCT>` being the trial's NCT id, are written by the skill's tools as a second stage. The first stage is that every worker group's answer is placed in one JSON file for the trial, as the card step's brief describes: `analyses/<NCT>/groups.json`.